**Passed audit, zero findings. Can we archive the Claude API eval and consider it done?**

A clean audit means the eval is sound today. Two ongoing practices are still worth adopting.

First, maintain it as a living suite: new production failure modes become cases, saturated items are hardened, and the judge is re-calibrated when it drifts.

Second, schedule a periodic strong-model review. Have a strong model read the cases, the rubric and a few graded transcripts, and ask it where a reasonable person would disagree with the label.

Both recommendations hold regardless of what an audit finds, so they apply to an eval with no findings as much as to one with many.